**`status: "running"` doesn't pause Claude**

`status: "running"` on a `tool_result` block marks a call as async on the Claude Messages API: the application answers at once and sends the outcome later. Claude keeps working in the meantime and remains free to call other tools, including one that deploys, refunds or pays. If the running call is the approval or check that such a step depends on, the risky call may come first. The application should turn it down until its own records show a pass.